E-bike firmware is being restructured by a coding agent on Claude Opus 4.8, and it loses the thread on changes that span dozens of files. The team lead wants stronger reasoning at the same token rates.

Claude Opus 5 is a drop-in upgrade from Claude Opus 4.8, with the same feature set and the same $5 / $25 per million tokens (input / output). It is a step-change in capability, built for complex agentic coding and enterprise work. It is strongest on deep reasoning, agentic and long-horizon work, and test-time compute scaling, meaning gains from more computation while answering. Code should handle `stop_reason: "refusal"` before reading `content`.

Claude Opus 5 costs half as much as Claude Fable 5.1 ($10 / $50), but the Fable models remain the highest-capability tier. Later Opus releases exist too: Claude Opus 5.6 is the current Opus and the default model.